`/claude-api latency-optimize` starts from where the time goes in a Claude-powered app, and `/claude-api cost-optimize` starts from where the money goes. That starting point separates them from `/claude-api hillclimb`, which works from an eval's failures. Both reuse the existing eval to check that quality holds. A hill-climb's final report names one of them as the next workflow when the hill-climb's goal was neither cost nor latency and one of the two still matters to the developer.